**To cut noise, I use different sampling settings in my Claude eval than we plan to ship. Good practice?**

No. Run the eval with the sampling parameters you intend for production, and remove noise from the setup instead. Several harness features add run-to-run variance that has nothing to do with the system under test:

- unseeded randomness
- stochastic simulators without a fixed seed
- unordered iteration that reaches the model or the grader
- timestamp-dependent paths

Pin the seeds, including the simulator's, and sort anything whose order matters, such as a collection of items that gets inserted into a prompt. Check for paths built from timestamps as well, since they differ on each run.